**Filling in the compartment condition on Claude Enterprise**

On Claude Enterprise, an admin editing an AWS KMS key policy for a customer-managed encryption key (CMEK) has a single compartment ID to enter, since the whole organization shares one value. To get it, sign in to claude.ai, go to **Organization settings**, open **Data and privacy** (https://claude.ai/admin-settings/data-privacy-controls), and find the key. The compartment ID is copied from that key's entry in the section called **Encryption keys**.